**Subagent (Claude Managed Agents, beta)**

A subagent is an agent that receives a task from another agent, called the coordinator, inside one Claude Managed Agents session. A session arranged this way is a multiagent session. Subagents do not get a sandbox of their own: the coordinator and every subagent run in the same container and use the same filesystem. What stays separate is the conversation, since each agent has its own thread, an event stream isolated from the other agents' contexts.